Messages API requests are the customer traffic that a company serves when it offers Enterprise Frontier Safeguards (EFS) to its own customers. EFS lets eligible customers use supported Claude models while their safety data stays in a bucket held by the company or the customer. No other API is listed for the feature on the Claude API, Amazon Bedrock (bedrock-runtime), Claude Platform on AWS, or either version of Claude Models on Google Cloud (Anthropic managed or Google managed). All five platforms mark this Messages API support as beta.